Claude adds working spreadsheet features when it organizes invoice data, so the result goes beyond a tidied table. The file it creates can include a clickable filter on each column, frozen headers, trend charts and formatting, all chosen to make the spreadsheet functional and easy to use. These features show up once the file has been downloaded and opened; the preview inside the chat displays just the basic data structure.